A warehouse manager opens the morning handoff from an overnight inventory agent on Claude Fable 5.2 and finds labels the agent coined mid-run. She never saw its tool calls or files, as is usual for readers of such reports.

Anthropic suggests adding a "Communicating clearly" block to the system prompt. It opens:

```text
# Communicating clearly
Write for an intelligent but low-context reader. The person reading has not seen your tool calls, your reasoning or the files you opened, and may be switching in from other work.
```

The rest asks for self-contained messages with key points in the first few sentences, plain words, and no terms or abbreviations invented during the work. It calls for writing mostly in ASD-STE100 Simplified Technical English style: short sentences, one idea each, active voice, and one consistent word per thing. Connected ideas go in flowing prose, while bullets are reserved for separate items.